When a Home Screen widget that Claude made won't load, "Fix with Claude" may appear. For other edits, such as a new goal, a person can return to the original chat and write "Set the goal to 10." Alternatively, the box at the bottom of the widget in Artifacts accepts the change and begins a new chat. These are the editing routes for custom widgets, in beta in Claude for iOS on Pro, Max, and Ultra.